# Sprint planning cards: Claude Enterprise admin tooling

Each card covers a capability that was in beta for Claude Enterprise organizations when it was announced.

## Card 1: Upload verdicts from our AI security server
*As an administrator, I want our server to allow or deny files that members upload on claude.ai.*

Basis: File checks for Inference hooks, announced December 4, 2026.

Acceptance criteria:
- The server's decision is made before a file is stored.
- Our internal description says "some files", because File checks don't cover every upload.

## Card 2: Keep an Access bundle's contents current
*As a tools owner, I want a script to maintain the GitHub repositories and plugins in a Claude Tag Access bundle.*

Basis: Claude Tag API endpoints added December 3, 2026.

Acceptance criteria:
- Every call sends the `experimental-claude-tag-2026-10-21` beta header.
- The endpoints read and replace, so the script reads the current repositories or plugins first and builds the replacement from them.

## Card 3: Label new-style projects in our inventory
*As a reporting developer, I want to tell projects of the new projects experience from other projects.*

Basis: Compliance API coverage added November 30, 2026.

Acceptance criteria:
- A project with `is_coordinated` set to `true` and an ID starting with `chan_` is labeled as new.
- Its sessions are fetched from the remote session endpoints.
- Only `chan_` IDs go into the `project_ids[]` filter on the remote session list, which accepts no other project IDs.

```python
# Python: select IDs that the project_ids[] filter accepts
valid_ids = [pid for pid in project_ids if pid.startswith("chan_")]
```